**Q: I'm new to the Anthropic Terraform provider. Our Slack workspace ID looks like `T0123ABCD`, so I expect to see that in `sources.guest_policy.slack_workspace.slack_workspace_id`. Will it match?**

It won't. In the `anthropic_beta_claude_tag_slack_workspaces` data source, the `slack_workspace` level has a single read-only string, `slack_workspace_id`, holding the workspace's identifier that starts with `slws_`. Slack's own identifier, which starts with `T`, is a different value and is found at `items.slack.workspace_id`. This holds wherever the level appears under `items.sources.environment_id`, `items.sources.guest_policy` and `items.sources.instructions`.

The name can mislead because the data source also has an optional top-level argument called `slack_workspace_id`. That argument takes Slack's identifier, as in `slack.workspace_id`, and not the workspace's `id`.